The assets component belongs to the Spotify Ads API plugin, a Claude marketplace plugin that manages Spotify ad campaigns through natural language. It uploads, lists and manages Spotify Ads API creative assets, meaning the media files used in ad campaigns. Three kinds of creative are named in its description: audio, video and images.